**Q: I have a `target_id` that came from the Claude Tag API, yet fetching it gives a 404. What would cause that?**

Two documented cases produce a 404 from Get Bundle Target, the Claude platform's beta organization API call that returns one Bundle Target (the record of a Claude Tag Bundle's attachment to a Slack channel or workspace):

```
GET /v1/organizations/claude_tag/bundles/{bundle_id}/targets/{target_id}
```

In the first case, the `target_id` identifies a Bundle Target that belongs to a different Bundle than the `bundle_id` in your path. In the second, the Bundle Target has been detached. Check that the two identifiers belong together, then check whether someone has detached the Bundle from that channel or workspace.